Audience context and key questions are two kinds of background worth giving Claude along with a program data file. Audience context says who will see the result, whether board members, funders or staff, and it shapes how complex the visualizations are and what they emphasize. Key questions tell Claude which decisions the visualizations will inform and which patterns the user wants surfaced. Both go into the Claude conversation in addition to the raw data.